Claude Tag handled varied work during a two-week test by Carvana's wholesale platform team, according to Anthropic's case study. It traced an intermittent reporting gap to a downstream service rather than the system initially suspected. It scoped a feature request down to a precise set of changes and caught a design trap the requester had missed. After triaging a build failure, it walked back its first conclusion when a retry proved it wrong. Told an infrastructure outage likely caused one alert, it stood down, checked that nothing bad had slipped through, and flagged the follow-up for once the outage cleared.